A logistics firm has leased three warehouses and closed an old depot. The facilities coordinator asks IT to bring the emergency addresses and locations in Zoom Phone up to date, loading the new buildings together if possible. The IT engineer wants to know which permission his app must request.

The classic OAuth scopes reference in the Zoom plugin, kept in the anthropics/knowledge-work-plugins repository, associates these emergency APIs with `phone:write:admin`. "Batch add emergency service locations" handles the warehouses as a batch, and "Update emergency service location" corrects an entry later. "Add an emergency address" and "Delete an emergency address" manage addresses, and "Delete an emergency location" removes the depot. The engineer selects `phone:write:admin`, which the reference describes as "View and manage all users' phone information".